**A `max_tokens` pause, field by field**

A `max_tokens` pause in Resumable Messages (Claude API, beta) happens when a response reaches its output limit and returns a resumption token. In this example, `claude-opus-5-6` was asked for a 20,000-word guide with `max_tokens=32768`. It finished a `thinking` block, then reached the limit inside a `text` block. Both `stop_reason` and `stop_details.type` report `"max_tokens"`.

```json
{
  "id": "msg_01XFDUDYJgAACzvnptvVoYEL",
  "type": "message",
  "role": "assistant",
  "content": [{ "type": "thinking", "thinking": "", "signature": "EqQBCgIYAhIM..." }],
  "incomplete_content": [{ "type": "incomplete_text", "text": "An ind", "citations": null }],
  "stop_reason": "max_tokens",
  "stop_details": {
    "type": "max_tokens",
    "resumption": { "type": "available", "token": "Er0BCkYIBxgC..." }
  }
}
```